Waiting on a ticket to the organization's admins is holding up Farida, who runs the workspace for a hiking-trail recommender. She wants that workspace's Claude traces to flow into the monitoring feed other teams already use.

She may be able to do it herself in the Claude Console. Someone with the developer role in the organization and the Workspace Admin role in a workspace can add that workspace to a telemetry destination, or remove it, when the destination's Workspaces setting is **Selected**. A destination is where the Claude API sends OpenTelemetry spans, and Selected means it covers only chosen workspaces.

On the OpenTelemetry settings page, she sets the **Workspace** filter to her workspace and opens the **More actions** menu in the destination's row.

This route doesn't exist on Claude Platform on AWS. The Console there has no Workspace Admin role, and the IAM policy decides who can add or remove a workspace.